**How long a paused question can wait**

Grace administers an approvals queue built on Claude Code. A `claude -p` run is waiting on a designer who has left for a long holiday, and Grace wonders whether the pending question will expire.

The run paused because a `PreToolUse` hook returned `permissionDecision: "defer"`, which ends the turn so the tool call can be resumed later. A deferred call has no timeout and no retry limit, so a slow reply is fine in itself.

The practical bound is session storage. The session stays on disk until the `cleanupPeriodDays` retention sweep deletes it, after 30 days by default. Grace should get the answer, from the designer or someone covering, and run `claude -p --resume <session-id>` with the same permission host before the sweep removes the session.